**I have an agent ID and an environment ID. What next?**

*Both are sitting in shell variables, and `ant` points at my self-hosted Claude Managed Agents server. How do I get from here to an actual conversation?*

Two `ant` CLI commands do it. The first starts a session and captures its ID, and the second connects your terminal to that session:

```bash
SESSION_ID=$(ant beta:sessions create --agent "$AGENT_ID" \
  --environment-id "$ENVIRONMENT_ID" --transform id --raw-output)
ant beta:sessions connect "$SESSION_ID"
```

Note the flag names: the agent goes in `--agent`, while the environment goes in `--environment-id`. With `--transform id --raw-output`, the create command outputs the session's ID, which lands in `SESSION_ID`. The connect command opens a chat view for talking with the agent, and it needs an interactive terminal.